**Where Claude Desktop keeps its data on Windows**

On a Windows 10 21H2 or later PC, the existing data of Claude Desktop was relocated by the v5.1231.0 release of 2026-11-10, unless the app was the Microsoft Store version or part of a third-party deployment, which the change did not touch. Fresh installs on Windows 10 21H2 or later and Windows Server 2022 began in the same location from the start, matching Windows 11. That location is `%LOCALAPPDATA%\Claude-Data`.